**Does the AWS profile for Claude Desktop on 3P have to exist on SSH hosts?**

*We set an AWS profile name in the Claude Desktop config, and people also run Code sessions over SSH. Is the profile on their laptops enough? And could we reuse our broad admin profile on the servers?*

The laptop's profile isn't enough. With `inferenceBedrockProfile` set in Claude Desktop on 3P, a Code session over SSH to a Linux or macOS host signs in with that host's own AWS profile of the same name. Every user therefore needs the profile on every host they connect to.

Don't reuse the admin profile. Give the host profile inference access only, since the `aws` commands that Claude runs on that host use the same profile. One exception affects which credentials apply: with `claudeCodeProcessWrapperEnabled` on, a host's launcher leads.